Pyvar Arch API Gateway is a plugin listed in the Claude plugin marketplace on claude.com. It appears under three categories: Engineering, APIs and Code. The one-line summary on its listing reads "Arch: FastAPI, Pydantic v2, JWT and API-key auth, orjson, rate limiting, OpenAPI", where "Arch" stands for architecture. Those six items are the architecture topics that the plugin is described as covering.